**Q: A big response shows up unformatted in the MCP Inspector, and one schema pattern says "unverified". Did something break?**

Nothing broke. The MCP Inspector (v2) limits work whose size a server controls:

- **Schema patterns** from a server are checked with a linear-time matcher under per-pattern and per-schema limits. A pattern beyond those limits is reported as unverified.
- **Pretty-printing** in the content viewer is capped, and a payload over 256 KiB is shown unformatted.
- **Streamed responses** have their recorded body capped in the Network log, so a server that streams without end cannot exhaust the web backend's memory.

Your response is probably over 256 KiB, and the pattern went past one of the matcher's limits.